**Before I write a patch-style update for `multiagent`, what has to be true for my other settings to survive it?**

Two things must hold together: the block stored on the agent has the type `multiagent_20261001`, and your update uses `multiagent_20261001` as well. The `multiagent` block is the Claude Managed Agents (beta) setting that lets an agent hand work to other agents. With that type on both sides, the update is merged, so anything you leave out retains its stored value, whether it sits at the top of the block or within `subagents` or `workflows`. If either side is the `coordinator` type, the block is replaced whole. Even in a merge, a `predefined_agents` list you send, or a setting sent with a new `type`, replaces what was stored.